**Q: What does `ant beta:worker run` actually do inside each container in the claude-quickstarts self-hosted Docker demo, and when does it quit?**

Each container in that demo handles a single managed-agent session, and `ant beta:worker run` is its entrypoint. It downloads the agent's skills and serves the session's tools, which are `bash`, `read`, `write`, `edit`, `glob` and `grep`. It also sends heartbeats for the work-item lease, meaning the claim on the queued session that the container is serving. The container exits 60 seconds after the session idles. In the output of the demo's `start.sh` script, you see lines such as `downloaded skill ...` and `executing tool ...`, then `session idle after end_turn; stopping`, and the container exits.